An engineer at a language school, Amara, has attached a software microphone and a software camera to her practice-conversation bot. She now has sound samples and picture frames ready and needs to know where in her code to hand them over.

For virtual devices in the Zoom Video SDK for Linux, the Zoom plugin's SDK architecture guide (anthropics/knowledge-work-plugins) sends data from the start-send callbacks. The virtual mic's callback is `onMicStartSend` and the video source's is `onStartSend`. Each uses a sender object that was stored earlier, when the device was initialized through `onMicInitialize` or `onInitialize`.

Audio is sent with:

```cpp
audio_sender_->Send(data, len, sampleRate);
```

Video is sent with:

```cpp
video_sender_->sendVideoFrame(y, u, v, w, h, 0, rotation);
```

Amara puts the first call in her mic's `onMicStartSend` and the second in her video source's `onStartSend`.